# Walkthrough: the first days after turning off Anthropic Human Review

An Organization Admin on Claude Platform turns off Anthropic Human Review, Anthropic's staff review of automated safety findings, for one workspace. The option comes from Enterprise Data Controls, which is in beta. This walkthrough follows what happens to Access Transparency, the feature that logs an `anthropic_access` event in the Compliance API Activity Feed when Anthropic personnel view covered data.

**The moment of the change.** The admin enables nothing else. Turning off review activates Access Transparency for that workspace, and no setting reverses it. Turning on Enterprise Frontier Safeguards (EFS) or attaching a customer-managed key would have done the same. Claude Models on Google Cloud (Anthropic managed) lists the same triggers, but there review can be turned off only through EFS.

**The next 2 hours.** Recording begins somewhere in this window after Access Transparency turns on.

**The following day.** A teammate switches the Compliance API off, so nobody can read the events. Anthropic goes on recording Access Transparency events regardless. The organization's other activity during this period is never recorded, and it can't be recovered afterward.

**The day after.** The Compliance API is back on, events recorded during the gap are readable, and the feed shows no `anthropic_access` events. The admin reads that result with three limits in mind:

- It shows no access by Anthropic personnel only for what Access Transparency covers.
- Delivery can lag the access by up to 2 business days, so a recent view may still be missing.
- On Claude Platform, it reveals nothing about data in customer-owned storage, which currently has no Access Transparency record.